**If I tell Claude Code "make F1 pass" in the StockPilot workshop, what is it supposed to do?**

F1 is one of the eval tasks in StockPilot, Workshop W5 of Code with Claude 2026. The workshop's `.claude/CLAUDE.md` gives Claude Code a five-step routine for that request, and for "do step N" or "fix this" as well. First comes one short paragraph explaining what is wrong, what the change does and which framework principle it maps to. Second, it should show evidence the learner can see. Third, it makes the edit, without refusing and without making the learner ask twice. Fourth, it narrates the diff in one sentence that says what changed and which eval task should now flip. Last, it checks understanding with one question and moves on; the file says this is "Not an interrogation."